A developer on an agency tooling team is reviewing a plugin before recommending it to coworkers. It comes with a hook command and a small helper server that runs on the laptop. He is inclined to skim that code, reasoning that whatever Claude launches is boxed off from the rest of the machine.

That reasoning does not hold in Claude Desktop on Claude for Government. The app has a sandbox virtual machine, where shell commands and model-written code run for Chat and Cowork, and Code sessions have a sandbox of their own for shell commands on macOS and Linux. Hook commands and local MCP servers are in neither one. They run as programs under the user's own account, outside both the sandbox virtual machine and the Code session sandbox. He should read them as he would any program that a coworker runs under their own login.